Bytes from an `io.Reader` are what a Go program supplies as the content of a Claude Files API upload, in the `File` field of `anthropic.FileUploadParams`. The multipart encoding can also carry a name and a content type, for instance `report.pdf` with `"application/pdf"` or `upload_me.txt` with `"text/plain"`. The Claude API Go SDK helper that attaches both to the reader is `anthropic.File()`.

```go
report, err := os.Open("report.pdf")
if err != nil {
    log.Fatal(err)
}
defer report.Close()

params := anthropic.FileUploadParams{
    File: anthropic.File(report, "report.pdf", "application/pdf"),
}
```